Which of an agent's calls originate from your network once you host tool execution yourself? Bash commands, file operations, and any custom tools that your worker program serves do. A web search or web fetch is performed on Anthropic's side instead, and it is Anthropic that connects to the agent's MCP servers. This split between locally executed and Anthropic-executed work is how a self-hosted sandbox behaves in Claude Managed Agents (beta).